**Q: Where do examples go in a Claude prompt? Top or bottom?**

In the middle. A good place for examples is between your instructions and the new message that Claude should answer. A prompt for an app on Claude Platform then runs in this order:

1. Your instructions, such as a description of the style you want.
2. The examples, each pairing a message with the reply you'd want back.
3. The new message for Claude to answer.

Take an app that drafts replies to customer reviews. The style description comes first, sample reviews with their posted replies come next, and the prompt closes with "Write the reply to this review:" and the new review.